**A catalog query that returns far more than Claude needs**

An inventory tool might send back an entire product catalog when the answer depends on five items. Under standard tool use, all of it would enter Claude's context. The same assistant might also need dozens of linked lookups, each a separate round trip. Either symptom, oversized intermediate results that should be filtered first or a long chain of calls, points to programmatic tool calling, the Claude API feature in which a script makes the calls and hands Claude only its final output.